**Finding out what a role grants in an organization**

To see which permissions a role grants within an organization, a caller of the Claude Compliance API needs two identifiers, one for the organization and one for the role. Both go into the URL path, the first as `org_uuid` and the second as `role_id`, and the path ends in `/permissions`:

```
GET /v1/compliance/organizations/{org_uuid}/roles/{role_id}/permissions
```

The API reference names this GET operation List Compliance Role Permissions.